**Q: Claude Enterprise MCP tunnels have a setup token and a connect token, and I keep mixing them up. Which one does the post-forward-proxy log check exercise?**

A: The connect token. When the tunnel client writes `relay authenticated` to its log, Anthropic has accepted the connect token. The setup token is a separate credential: its holder can add or revoke a certificate authority (CA) on the tunnel, a running install doesn't need it, and you should have it revoked as soon as setup passes.

Read the content of the `relay authenticated` lines too, because in a passing check they list your route names. The same search should turn up no `at capacity` line. Both expectations hold for Helm and Docker Compose installs.